The Individual Contributor License Agreement v2.2 (CLA.md) of the claude-tag-plugins project, owned and managed by Anthropic, PBC, disclaims contributor warranties in Section 6. Unless applicable law requires otherwise or the matter is agreed to in writing, contributors provide their Contributions (the original works they intentionally submit) on an "AS IS" basis, without warranties or conditions of any kind, either express or implied. The disclaimer includes, without limitation, warranties or conditions of title, non-infringement, merchantability, or fitness for a particular purpose.